Anthropic's guide "The AI investment firm" describes how an agent handles open research questions, giving the examples of sizing a market and assessing a founding team. The agent breaks the question into subquestions and searches independent sources for evidence. It then returns either a cited report or a diligence checklist with findings.